**Recipe: a Claude API script in TypeScript that titles a draft stored on disk**

*Ingredients.* The package `@anthropic-ai/sdk`, added with `npm install @anthropic-ai/sdk`, and a credential in the environment. Its default export is the `Anthropic` client class. Called with no arguments, the constructor finds `ANTHROPIC_API_KEY`, `ANTHROPIC_AUTH_TOKEN` or a profile saved by `ant auth login`, so no key has to be typed into the file.

*Method.*

```typescript
import fs from "fs";
import Anthropic from "@anthropic-ai/sdk";

const client = new Anthropic();
const draft = fs.readFileSync("./draft.txt").toString();

const response = await client.messages.create({
  model: "claude-opus-5-6",
  max_tokens: 16000,
  messages: [{ role: "user", content: `Suggest a title for:\n${draft}` }],
});

for (const block of response.content) {
  if (block.type === "text") {
    console.log(block.text);
  }
}
```

*Notes on the steps.*

1. The bare path `./draft.txt` is looked up in the current working directory, meaning the folder from which the script is started. That suits a draft that the person running the script supplies. A file that ships beside an ES module script needs the script's own folder instead, which `const here = path.dirname(fileURLToPath(import.meta.url))` provides.
2. The awaited call carries the three fields of a basic request: `model` names the model, `max_tokens` is set here to `16000`, and `messages` holds `{ role, content }` entries.
3. What comes back is a list of blocks and not one string. `response.content` has the type `ContentBlock[]`, a discriminated union whose members are told apart by `.type`. The `if` test narrows each block to the text variant, and only then is `.text` available. Writing `response.content[0].text` without that test is rejected by TypeScript.